**Replying to a paused tool call in Claude Managed Agents (Go)**

*I can see a tool call waiting for permission on my stream. How do I send back a yes or no, and which ID goes in?*

Your answer is a tool confirmation event, sent with the same `client.Beta.Sessions.Events.Send` method that carries user messages in the Go SDK's beta API. Fill in `OfUserToolConfirmation`, and set `ToolUseID` to the ID of the streamed event whose permission evaluated to `ask`, which is `current.ID`. This example denies the call:

```go
current := stream.Current()
if current.EvaluatedPermission == anthropic.BetaManagedAgentsAgentEvaluatedPermissionAsk {
    result := anthropic.BetaManagedAgentsUserToolConfirmationEventParamsResultDeny
    if _, err := client.Beta.Sessions.Events.Send(ctx, session.ID, anthropic.BetaSessionEventSendParams{
        Events: []anthropic.BetaManagedAgentsEventParamsUnion{{
            OfUserToolConfirmation: &anthropic.BetaManagedAgentsUserToolConfirmationEventParams{
                ToolUseID: current.ID,
                Result:    result,
            },
        }},
    }); err != nil {
        panic(err)
    }
}
```

To let the call proceed, assign `anthropic.BetaManagedAgentsUserToolConfirmationEventParamsResultAllow` to `result`.